Staff at Omar's trucking firm complain that they click an approval button every time their assistant looks up the weather, even though the lookup changes nothing. Omar wrote the Model Context Protocol (MCP) server behind it and wants a way to say that the tool is only reading.

Tool annotations carry that message. They can tell a host, the application that connects to the server, that a tool only reads data and that the data comes from an outside service. The host can then, for example, run the tool without asking the user to confirm each call. With the TypeScript MCP SDK, Omar passes an object like this as `annotations` when registering the tool:

```typescript
const weatherToolAnnotations = {
  readOnlyHint: true,
  destructiveHint: false,
  idempotentHint: true,
  openWorldHint: true,
};
```

Annotations are hints, not guarantees. A host should rely on them only for servers it trusts, and skipping the confirmation is the host's choice.